Widening a Claude Tag host rule to subdomains calls for a wildcard host, and narrowing it to certain paths calls for path patterns. Both settings live in the same part of the rule, which is formally a domain entry in a Bundle. That part holds `hosts`, `ports`, `methods`, `path_patterns`, and `condition`, and it is named `match`. The Claude Tag API that accepts and returns it is a beta restricted to Claude Enterprise organizations.